To see the requests an employee gave Claude Code or Cowork on their own machine, or Claude inside an add-in, along with what came back, query the local session endpoints of Anthropic's Compliance API. The person must have been signed in with a Claude Enterprise account for the session to be returned. Read the result as the record of what Claude was asked and what it returned; events on the device itself are outside what the transcript describes.